Following a teammate's notes, a developer at a fitness-studio franchise opens **Organization settings** in claude.ai to get a credential for pulling Claude Enterprise activity. The **API** entry in the notes is not on the screen.

Creating a Compliance Access Key, the credential for Claude's Compliance API, can stall in two visible ways: the **API** page is missing, or the compliance scopes are unavailable during key creation. Both symptoms have the same two possible causes.

One is the role. Only the organization's primary owner or an organization owner can create the key in claude.ai, so other roles need to ask one of them.

The other is that the Compliance API has not been enabled for the organization. The primary owner enables it on the API settings page in claude.ai. If the parent organization is enrolled in Centralized Management, a parent organization owner enables it at admin.claude.com/api-keys instead.